**"All capabilities," "All generally available," and "Only selected"**

These three settings on the Capabilities tab determine how a Claude Enterprise custom role treats capabilities, including future ones. "All capabilities" and "All generally available" both pick up new capabilities automatically as they launch. "Only selected" works differently: the role includes only the capabilities that you select. The two automatic options differ in scope, since "All capabilities" also covers beta and research preview capabilities.